**Changing instructions late without losing cached history**

A long Claude Messages API conversation has its earlier turns in the prompt cache, and the application now needs a new instruction as authoritative as the top-level `system` field. On supported models, it can add an entry such as `{"role": "system", "content": "Reply in French."}` immediately following a user turn. Whatever precedes the entry isn't invalidated in the cache. Each subsequent request must leave the entry in that spot. This is a mid-conversation system message.